# Design skills in Claude Code

Claude Code bundles three skills for visual work, and each is invoked as a slash command.

`/dataviz [request]` covers charts, graphs, and dashboards. Under its guidance, Claude selects the chart form that suits the data and assigns color by role. A bundled script validates the palette for colorblind safety and contrast, and Claude applies rules for marks, interaction, and accessibility. The palette is a brand-neutral placeholder, which you replace with your own.

`/design [brief]` drafts UI mockups, screen flows, landing pages, or posters. They are laid out as artboards on a single canvas and published as a Claude Design artifact, as in `/design a settings screen for a mobile banking app`. Three conditions apply: Claude Code v2.1.265 or later, a session where artifacts are available, and an account where the Design template is available. Claude Desktop on a third-party provider has separate requirements.

`/design-sync [hint]` starts from existing code. It publishes the repository's React design system to claude.ai as a Design System artifact, and the hint can name the system, as in `/design-sync Acme DS`. Publishing needs v2.1.329 or later and a session that meets the requirements, and otherwise the sync stops. The command is unavailable on third-party providers and through a Claude apps gateway.

Three related commands no longer exist. `/design consent`, `/design revoke`, and `/design-login` were removed in v2.1.349 because standalone Claude Design at claude.ai/design has closed, and `/design-sync` no longer needs them. On an earlier version, run `/design-login` if `/design-sync` asks for it.